**Practice problem with solution: effort in a coding assistant**

*Problem.* A coding assistant built on the Claude API holds long conversations and runs an agent loop of tool calls for each user turn. Most turns are small requests such as renaming a variable. Some ask for a refactor across many files. The interface has a "Refactor" command, but users also type free-form requests. Propose a way to cut waiting on small turns without weakening the large ones, and say how to test it.

*Solution.*

(a) **Mechanism.** Effort sets how many tokens the model spends. Its per-message form changes the level between user turns while keeping the cached prefix, the processed conversation history that later requests reuse. Run routine turns at the lower level and raise effort only where a turn needs it. Check the form's restrictions first, including when a change takes effect and whether it combines with any setting that turns thinking off.

(b) **Deciding which turns are hard.** The "Refactor" command gives the task type directly. Free-form requests need something else, such as a classifier. Its wait belongs in the latency total, and its mistakes belong in the result: a hard turn labeled routine runs at the lower level.

(c) **Choosing the two levels.** Sweep the levels on an eval. When measuring seconds, interleave the levels in time, and do not run one level to completion before beginning the next.

(d) **What to log.** In an agent loop, a different effort level usually changes the number of calls along with the tokens spent in each, so log calls per task next to tokens and seconds.